# Pre-flight checklist before adopting skills in Claude Managed Agents

Skills are reusable, filesystem-based resources that give an agent domain expertise. Confirm these four points before you build on them.

**1. Release status and platform.** The feature is in beta, and its beta header is `managed-agents-2026-04-01`. It is offered in beta on four platforms: the Claude API, Amazon Bedrock, Claude Platform on AWS, and Claude Models on Google Cloud (Anthropic managed).

**2. Model.** The agent's model must be one of these IDs:

```
claude-fable-5-2       claude-mythos-5-2
claude-fable-5-1       claude-mythos-5-1
claude-fable-5         claude-mythos-5
claude-mythos-preview  claude-opus-5-6
claude-opus-5-5        claude-opus-5
claude-sonnet-5-6      claude-sonnet-5-5
claude-sonnet-5        claude-haiku-5-5
claude-haiku-4-5-20251001
claude-opus-4-8        claude-opus-4-7
claude-opus-4-6        claude-sonnet-4-6
claude-opus-4-5-20251101
```

**3. Delivery route.** There are two ways to get a skill to an agent. You can list it in the agent's `skills` array (named `Skills` in the C# and Go SDKs), or you can load it from a GitHub repository mounted on the session. Amazon Bedrock differs: its agents take skills from folders and use neither the Skills API nor a GitHub repository. If you choose the repository route, mount only repositories you trust, because anyone who can commit to one can add or change a skill, and the platform loads it at session start with no review step. Repository discovery runs in cloud sandboxes, and self-hosted sandboxes don't support GitHub repository resources.

**4. Data retention.** Managed Agents skills aren't eligible for zero data retention (ZDR). The one exception is self-hosted Managed Agents under Legacy ZDR. A session is a stateful resource, and its transcript remains until you delete it.